**Briefing for Retail Executives: Leadership's Part in Scaling AI**

*Who this concerns.* Anthropic's Enterprise AI Transformation Guide for Retail defines executive leadership as five roles: the Chief Executive Officer, Chief Financial Officer, Chief Marketing Officer, Chief Operating Officer and Chief Merchandising Officer.

*What executives should learn.* The guide recommends that AI training for this group center on strategic decision-making. That covers evaluating AI vendors, understanding competitive implications, assessing return on investment (ROI) in retail-specific terms, and balancing innovation with brand integrity.

*How ROI should be judged.* Four retail-specific terms are named for the assessment: conversion rates, customer lifetime value, inventory efficiency and operational cost reduction.

*Programs that build skills in the wider workforce.* According to the guide, peer mentorship programs pair experienced AI users with beginners, which builds skills and creates support networks at the same time. Certification programs validate competency, and the guide says that they signal organizational commitment when they are tied to promotion decisions.

*How specialist teams should be organized.* Centers of excellence are specialized teams that sustain and expand a retailer's AI capabilities. Anthropic's guide recommends giving them clear accountability. It also recommends cross-functional representation, for the stated purpose of preventing siloed thinking.